**We switched off Require trusted devices last week. Shouldn't our protected claude.ai projects be back to normal for tagging?**

No. A project that is protected stays that way after your organization turns the setting off.

**Require trusted devices** is under **Remote sessions** on the **Capabilities** page in claude.ai **Organization settings**. While it is on, a private project that someone creates on a trusted device can start out protected, meaning that people can use it only on a device that they registered as trusted. This applies to the new projects experience. Because the protection persists, Admin API key requests for that project's tags through the beta project tag endpoints continue to return `404`.